# Migration guide: converting an existing Claude tool to strict mode

Tools that were first written without strict mode can be upgraded in place. The motive is usually a runtime error: a tool defined without `strict: true` can receive inputs with incompatible types or with required fields missing. An integer `passengers` parameter, for instance, might arrive as `"2"` or `"two"`, while strict mode produces `passengers: 2`.

**Step 1: review the schema.** The `input_schema` of a strict tool uses standard JSON Schema format, but only a subset of JSON Schema is supported. Compare the existing schema with the JSON Schema limitations for the Claude API before changing anything else.

**Step 2: add the flag.** Strict tool use is switched on per tool definition. The `strict` key is a top-level property, a sibling of `name`, `description` and `input_schema`.

**Step 3: send the tool.** In the Python SDK, the definition goes into the `tools` list:

```python
client = anthropic.Anthropic()

weather_tool = {
    "name": "get_weather",
    "description": "Get the current weather in a given location",
    "strict": True,  # the added line
    "input_schema": {
        "type": "object",
        "properties": {
            "location": {"type": "string"},
            "unit": {"type": "string", "enum": ["celsius", "fahrenheit"]},
        },
        "required": ["location"],
        "additionalProperties": False,
    },
}

response = client.messages.create(
    model="claude-opus-5-6",
    max_tokens=1024,
    messages=[{"role": "user", "content": "What's the weather like in San Francisco?"}],
    tools=[weather_tool],
)
print(response.content)
```

Python spells the values `True` and `False`, and the same flag in JSON is written `"strict": true`.

**Step 4: check the handler.** Schema conformance is guaranteed when the stop reason is `tool_use`, so the code that runs the tool should confirm that stop reason first.